Older MCP (Model Context Protocol) servers can still be used from the Python MCP tutorial client, and newer ones are not held back to an old protocol version. When a connection is set up, the version in use is the most recent one that both sides, client and server, support. For a server that is older, the `MCPClient` class of the tutorial has a fallback: the `2025-11-25` handshake.